**Late results sent with a `pause_turn` response**

A late result, in async tools on the Claude Messages API, is a later `tool_result` for a call first answered with `status: "running"`. The API accepts one sent with a `pause_turn` response that has an unfinished `server_tool_use` or `mcp_tool_use` call. Acceptance doesn't mean correct handling: a Claude model used with async tools, such as `claude-opus-5-6`, might treat the result as text in the other tool's output, tell the user, and wait. The recommended place for the late result is after the next response that isn't paused.